**Message Batches API and the preserved-thinking check**

The Message Batches API treats the preserved-thinking check leniently by default. The check, which applies to models such as Claude Fable 5.1, requires thinking blocks to match the history that produced them, and a request field taking `drop_block` or `error` controls the outcome. While that field is unset, the Message Batches API never fails an item on this check. It drops the failing blocks or, on some models, can let them through, and it sends no diagnosis header. Set `"error"` explicitly if batch items should fail.